**When the account is the cause of a Zoom Meeting SDK error**

Contacting support is the listed solution for two account problems in the Zoom Meeting SDK: a blacklisted account, which has code 103039, and a restricted account, which has code 102016/103014. Two further problems are about what the account supports. Missing support for call out is code 103025, and missing support for a requested feature is code 103024; in each case the relevant feature should be verified. These account-level entries are part of the general network/server error table in the Zoom plugin's Windows troubleshooting guide, kept in anthropics/knowledge-work-plugins for SDK v6.7.2.26830.